**Two formats for an External Storage ID**

An External Storage ID normally begins with `estrg_`. Through Claude Platform on AWS, however, storage with `provider_config.type` set to `aws` is identified by its bucket ARN, in the form `arn:<partition>:s3:::<bucket_name>`; `<partition>` there is the partition of the region the bucket is in. The Anthropic Terraform provider's `anthropic_beta_workspace` data source returns the ID in two places under `inference_data_privacy`, namely `safeguards_storage.external` and `transcripts_storage.external`, as the read-only string `external_storage_id`.

```hcl
data "anthropic_beta_workspace" "ws" {
  workspace_id = var.workspace_id
  betas        = ["efs-2026-10-01"]
}

locals {
  id = data.anthropic_beta_workspace.ws.inference_data_privacy.transcripts_storage.external.external_storage_id
}
```